Growing one list between calls is how a C# program carries a Claude API conversation from its first request to its second. The list opens with a user turn, gains Claude's answer, then another user turn, and finally a mid-conversation `SystemMessageParam`. Each `client.Messages.Create` call in the Anthropic C# SDK receives it as `Messages`, and its declared type is `List<MessageParam>`.

```csharp
List<MessageParam> messages = [new UserMessageParam { Content = "Review process() in utils.py." }];

var first = await client.Messages.Create(new MessageCreateParams
{
    Model = "claude-opus-5-6", MaxTokens = 1024, System = "You are a code reviewer.", Messages = messages,
});

messages.Add(new AssistantMessageParam { Content = first.Content.Select(b => new ContentBlockParam(b.Json)).ToList() });
messages.Add(new UserMessageParam { Content = "Now review the calling code." });
messages.Add(new SystemMessageParam { Content = "From now on, include type annotations." });

var second = await client.Messages.Create(new MessageCreateParams
{
    Model = "claude-opus-5-6", MaxTokens = 1024, System = "You are a code reviewer.", Messages = messages,
});
Console.WriteLine(second.ID);
```